# Questions about Claude Code's `/code-review` command

**When is `/code-review` the right command?**
Run it for fast feedback as you work. It also serves when you are the reviewer: give it a PR number to go through a teammate's pull request before you approve it.

**What can it look at?**
Your working diff, a pull request, a branch, or a path. That list is longer than the one for `/code-review ultra`, the command that starts ultrareview, a research-preview cloud review requiring a claude.ai sign-in. Ultrareview targets either your working diff or a pull request. Run with nothing after it, as below, it reviews the diff between your current branch and the default branch, including uncommitted and staged changes:

```text
/code-review ultra
```

**How long will I wait?**
Expect seconds to a few minutes for `/code-review`. For `/code-review ultra`, plan on roughly 5 to 15 minutes, during which you can keep working in the session.

**How deep does it go?**
The depth of `/code-review` scales with its effort argument. Ultrareview gets its depth from a multi-agent fleet whose findings are independently verified, which keeps the results focused on real bugs and away from style suggestions.

**What if ultrareview isn't available to me?**
Use `/code-review` to review your changes locally. Ultrareview isn't offered on Amazon Bedrock, Google Cloud's Agent Platform, or Microsoft Foundry, and Team and Enterprise plans need Claude Code v2.1.321 or later, cloud session access, and usage credits turned on for the organization.